Setting a timeout for an antiques-valuation agent, a developer looks for the minutes saved by showing the model a timer and finds only percentages. That is deliberate. In Anthropic's elapsed-time experiments with Claude Opus 5.5 on the Claude API, an attempt's wall-clock time included tool runs, so tool speed set part of it, and a developer's own tools will run at a different speed. Savings are therefore given as ratios between configurations. A "typical-task" figure is the median, over tasks, of each task's ratio between two configurations.

One caveat affects DRACO, the deep-research benchmark. An Anthropic-internal safety check that customer requests don't have added time to each request. The single agent without the sentence and clock made about twice as many requests, so the check probably makes those time savings look slightly larger. Minutes have to come from timing the developer's own runs.